**How long does a Managed Agents session remember the conversation? I figured it would expire along with the sandbox.**

The conversation history doesn't follow the sandbox's schedule. A session in Claude Managed Agents (beta) retains its history until you delete that session.

The sandbox, which holds the agent's files and installed packages, is on a separate clock: its state lasts only 30 days from the sandbox's creation. A session that you resume after that point still has its conversation history, but it starts from a fresh sandbox. Treat the two as distinct when you plan long-lived work.